Multi-agent support in Anthropic's skill-creator spins up independent agents that run evals in parallel. Every agent works in a clean context and has its own token and timing metrics. Anthropic introduced it in March 2026 to address two problems with running an Agent Skill's evals sequentially: the process can be slow, and accumulating context can bleed between test runs.